Two numbers come back when the developer of a fleet-maintenance assistant measures a long conversation with trimming rules attached, 25,000 and 70,000, and it isn't obvious which one describes the trimmed prompt.

When the Claude API token counting endpoint is called with `context_management` (context editing, beta header `context-management-2025-06-27`), `input_tokens` is the final count after the edits are applied. The nested `context_management.original_input_tokens` is the count before anything was cleared:

```json
{
  "input_tokens": 25000,
  "context_management": {
    "original_input_tokens": 70000
  }
}
```

So the conversation shrinks from 70,000 tokens to 25,000. In the Python SDK, with `response` returned by `client.beta.messages.count_tokens`, the savings are the original count minus the final one:

```python
saved = response.context_management.original_input_tokens - response.input_tokens
print(f"Savings: {saved} tokens")
```

For these values the difference is 45,000 tokens.